**Can Claude just save notes to files? Does that help on search tasks?**

It can, through what Anthropic calls a memory folder, which lets Claude write context to files and read them later as needed. Anthropic's April 2026 article on agent harness design presented it as one of the simple ways for Claude to choose for itself what content to persist, alongside compaction, in which Claude summarizes its past context.

Anthropic said it had seen Claude use a memory folder for agentic search, and it reported a result: on BrowseComp-Plus, giving Sonnet 4.5 a memory folder lifted accuracy from 60.4% to 67.2%.